Deleting a setup-created certificate authority (CA) while a Claude Enterprise MCP tunnel has no free slot is a mistake, so confirm that there is room first. The ceiling is two CAs per tunnel, and expiry alone doesn't free a slot: an expired CA keeps counting as long as it is unrevoked. Someone with the Owner or Primary Owner role can see the count in the **Certificates** list on the tunnel's page, reached from **Organization settings > Tunnels** at https://claude.ai/admin-settings/tunnels.